Sampling parameters are request settings that adjust how a model selects its output tokens. With Claude Sonnet 5.6 (`claude-sonnet-5-6`), they belong to the group of settings that can cause a request to return a 400 error. Forced tool use and prefill are in the same group. Anthropic covers all three in the Claude Sonnet 5.6 migration guide, under the heading "Request requirements."